**Decision Guide: Exit, Continue or Redirect**

A Claude Code slash command published through a marketplace can meet missing tools, wrong input and failed operations. The marketplace reference of the command-development skill (plugin-dev plugin, repository anthropics/claude-plugins-official) shows a different response for each case.

**Is a required tool missing?** Exit. The example collects every absent tool before reporting:

```
MISSING_DEPS=""

for tool in git jq node; do
  if ! command -v $tool > /dev/null; then
    MISSING_DEPS="$MISSING_DEPS $tool"
  fi
done
```

If `[ -n "$MISSING_DEPS" ]`, the command names the missing dependencies, gives installation links and stops.

**Is the missing tool needed for only some features?** Continue with reduced functionality, which the reference calls graceful degradation. Its example adds "github" to a `FEATURES` string when `command -v gh` succeeds and "docker" when `command -v docker` succeeds, then tests `echo "$FEATURES" | grep -q "github"`. Without the GitHub CLI it prints a warning about limited functionality and suggests installing `gh` for full features.

**Is the argument a common typo?** Redirect. The reference's "forgiving" command checks whether `$1` is "hlep" or "hepl" and shows help instead.

**Is the argument an unknown option?** Report it, list valid options with the most similar one marked, point to the `help` argument and exit.

**Did the operation itself fail?** Print checks of common issues. The diagnostic example runs `git rev-parse --git-dir 2>&1` to look for a Git repository, `test -w . && echo "OK" || echo "DENIED"` for write permissions and `test -f config.yml && echo "Found" || echo "Missing"` for a required file.